Claude Tag, Claude working in a Slack workspace, can't see your personal Slack account settings, because Slack doesn't expose them to apps. That covers your sidebar, notification preferences, channel membership, and DMs between you and other people. Claude can still help you organize channels: paste or screenshot the channel list, and it can propose a scheme that you then apply yourself.